**What gets recorded about a client engagement in the product-legal plugin**

To describe an engagement, which Anthropic's claude-for-legal product-legal plugin calls a matter, six things are written down. They are the parties (client and counterparty); the matter type, with a one-line rationale; key facts in 2–5 sentences covering the subject, the stakeholders, the stakes and how the matter departs from the default playbook; matter-specific overrides; related matters, each given as a slug plus a single line explaining the link; and notes on confidentiality. Each of these has its own heading in `matter.md`, whose template is defined by the matter-workspace skill.